A sales director at a payroll software company believes his best reps sound more like the company than its style guide does. He wants to know which recorded calls are worth studying.

Gong sales call transcripts are used by the discover-brand skill in Tribe AI's Brand Voice plugin for Claude Cowork to learn how a brand actually communicates in practice. The skill picks calls in three ways. It searches for calls tagged "won" or "closed-won", treating them as successful brand application. It filters by top performers, because their language patterns define the implicit brand voice. It also looks for calls tagged "demo", "discovery" or "closing". The director starts discovery with the plugin's slash command:

```
/brand-voice:discover-brand
```